**`~/.claude/projects/<project>/<session-id>.jsonl`**

This is the default path of a Claude Code session transcript, the JSONL file where Claude Code saves a conversation as you work. The `<project>` segment comes from the working directory path, with every non-alphanumeric character swapped for `-`. Long paths get special handling: when the converted name runs past 200 characters, Claude Code cuts it to 200 characters and adds a hash of the full path, which keeps the directory name inside filesystem limits.

```text
~/.claude/projects/<project>/<session-id>.jsonl
```